**My Claude Code plugin needs a Python library and a native Node module that compiles in `postinstall`. The automatic install handles neither. Where do they go?**

Install them yourself from a hook, into the plugin's persistent data directory, which is available as `${CLAUDE_PLUGIN_DATA}`. Claude Code's automatic dependency install covers npm and Bun registry packages pinned in a supported lockfile, and it runs with lifecycle scripts disabled, so a module that builds in `postinstall` downloads but doesn't compile. The hook approach is the answer whenever the automatic install can't provide a dependency. That includes packages that need their lifecycle scripts to build, Python dependencies, plugins locked with Yarn or pnpm, and dependencies that aren't registry packages, such as git dependencies.